**Q: What can kick off an automation built with Claude's Zapier connector?**

A trigger is the event that starts the automation, and the Zapier connector's listing in the Claude marketplace names these among its triggers:

- Lead and form sources: Facebook Lead Ads, Typeform, Jotform and Google Forms
- Commerce: Shopify orders and Stripe payments
- Scheduling: Calendly bookings
- Spreadsheets: new Google Sheets rows
- Email: Gmail or Outlook
- Webhooks

The listing introduces these with "Triggers include," so they are presented as examples. As an illustration, a form submission can serve as the trigger for an automation that adds a Google Sheets row and emails your team.